Omar has been told to protect his Zoom App's login with a secret value and a matching hashed value. He writes Node.js and wants the exact lines that produce them.

Those two values are the verifier and the challenge of PKCE (Proof Key for Code Exchange), which prevents authorization code interception attacks. The Zoom Apps security guide in the partner-built Zoom plugin (anthropics/knowledge-work-plugins) generates the pair with the `crypto` module:

```javascript
const crypto = require('crypto');

const verifier = crypto.randomBytes(32).toString('hex');
const challenge = crypto.createHash('sha256')
  .update(verifier)
  .digest('base64url');

req.session.codeVerifier = verifier;
```

The verifier is 32 random bytes written as hex. The challenge is the SHA-256 hash of that verifier, encoded as `base64url`. Omar keeps the verifier in `req.session.codeVerifier` and sends only the challenge to the frontend or puts it in the OAuth redirect URL.